# Q&A: Remote Control works for my teammate but not for me

Remote Control is the Claude Code feature that opens a session running on your machine to claude.ai/code and the Claude mobile app. These answers cover failures that affect one person in an organization.

**We're in the same Enterprise organization. Why am I told "Remote Control is disabled by your organization's policy"?**

If the organization manages your access with custom roles, your roles may be short a permission. Two are required: the cloud sessions permission and the **Claude Code remote control** permission. Ask an Owner to review your roles at **Organization settings > Roles** (claude.ai/admin-settings/roles) and grant whichever is absent.

**My error mentions `disableRemoteControl`. Will signing in again clear it?**

No, and the organization's Remote Control toggle won't either. The key has to come out of your settings files. If it lives in managed settings, your administrator is the person to ask.

**I see "Remote Control requires feature-flag evaluation" instead. What's different about my machine?**

An environment variable is turning feature-flag evaluation off, and the message names it. For `DISABLE_GROWTHBOOK`, `CLAUDE_CODE_DISABLE_FEATURE_FLAGS`, or `CLAUDE_CODE_DISABLE_NONESSENTIAL_TRAFFIC`, unset it in your shell environment or remove it from the `env` block of the `settings.json` file that defines it.

**What if it says "Couldn't verify Remote Control eligibility"?**

Your account hasn't been refused. Claude Code was unable to contact the feature-flag service that reports whether Remote Control is enabled for you, most often because you're offline or behind a proxy that blocks the request. Retry after you have network access, or run `claude doctor` to get details.